Fallback credit on Microsoft Foundry (hosted on Azure) is a beta feature of the Messages API. It lowers the cost of retrying a refused request on another model: the refusal returns a token, and a retry carrying that token is billed as if the conversation had been on the second model from the start. On this Azure-hosted offering, the feature is available for four models: Claude Opus 5.5, Claude Opus 5, Claude Sonnet 5.6 and Claude Sonnet 5.5.